**What to enter when connecting PagerDuty to Claude Tag**

Claude needs two values to reach PagerDuty from Claude Tag: a key to authenticate with and a host that it is allowed to call. The key created in PagerDuty is entered in the field labeled **Claude's API key**. The host `api.pagerduty.com` is preset in the field labeled **Allowed websites**, and only accounts on the EU service region swap it for `api.eu.pagerduty.com`. Both fields are on the PagerDuty connect form.